A delete request for a Claude Tag Bundle credential handles only Claude's side of a leak. In the Claude Tag API (beta, Claude Enterprise organizations only), a Bundle holds credentials that let Claude call outside services from Slack. Once a credential is deleted, the access that it gave Claude ends within about a minute. The outside service, however, goes on accepting the secret. If that secret has leaked, pair the deletion with a revocation at the service that accepts it.